**Q: A colleague's laptop runs our Bedrock Managed Agents Terraform fine, and mine halts with the identical config. What in my environment should I compare?**

Compare two things. The first is the environment variable `AWS_BEARER_TOKEN_BEDROCK`. When the Anthropic Terraform provider (in beta) targets Claude Managed Agents on Amazon Bedrock through `platform = "bedrock"`, it stops if that variable is set. Clear it in the shell where you run Terraform:

```bash
unset AWS_BEARER_TOKEN_BEDROCK
```

The second is the AWS identity behind the run. On Bedrock, Terraform has to run as an IAM role, not as an IAM user. If your colleague works under a role and you work as an IAM user, switch to a role before trying again.